Dana, a solo financial advisor, plans to put her meeting notes on the conference-room screen and doesn't want her clients to read a line like "I noticed your bond allocation drifted" written by an assistant.

The `/pre-meeting` skill in Anthropic's Claude for Financial Advisors plugin builds a client review prep document, and it tells Claude to write that document in the advisor's voice or in none. Claude is never to appear as "I", "me" or "my" anywhere in the file. That covers the talking points, and it applies even when the document never reaches the client. The language is also kept client-friendly throughout. The reason is that other people may read the file without the conversation around it, and the advisor may screen-share parts. The closing message Claude sends in chat is not part of the document, so the rule doesn't cover it.